A consultant has connected several work tools to Claude and is considering a deep review of his recent activity. His question is practical: what exactly gets looked at in each tool?

With the productivity plugin from Anthropic's knowledge-work-plugins repository, the deep review is this command:

```bash
/productivity:update --comprehensive
```

In this mode the `update` skill adds a step called "Scan Activity Sources", which tells Claude to gather data from the MCP sources that are available. For chat, it searches recent messages and reads active channels. For email, it searches sent messages. For documents, it lists recently touched docs. For the calendar, it lists both recent and upcoming events. The gathered activity feeds the mode's other two extra steps, which flag todos missing from `TASKS.md` (the plugin's task list) and suggest new memories.